**Q: CMEK plus Security posture. Which part does our key encrypt?**

The comment. With customer-managed encryption keys (CMEK), Anthropic stores the two parts of an attestation from the Security posture page in claude.ai differently:

* **Comment** (the written answer saved with the attestation): stored, encrypted with your key.
* **Fields** (the control, the value, the time, any end date, the attesting account): stored, not encrypted with your key.

Timing creates one exception. A comment saved before your key takes effect stays under Anthropic's key, and the key might not take effect as soon as you set it up. CMEK does not shorten how long either part is stored.